**Turning a named MCP prompt into a Claude conversation (Python)**

Prompts stored on a Model Context Protocol (MCP) server call for an MCP client that the application runs itself, because the `mcp_servers` API parameter suits remote servers where only tool support is needed. After the client fetches a prompt by name, its messages still have MCP types rather than Claude API types. Anthropic's Python SDK removes the need for hand-written conversion with `mcp_message`, imported from `anthropic.lib.tools.mcp`. The example assumes an `AsyncAnthropic()` client and a connected `mcp_client`.

```python
from anthropic.lib.tools.mcp import mcp_message

prompt = await mcp_client.get_prompt(name="my-prompt")
converted = [mcp_message(m) for m in prompt.messages]

response = await client.beta.messages.create(
    model="claude-opus-5-6",
    max_tokens=1024,
    messages=converted,
)
print(response)
```